**Bundles in Claude Tag**

Claude Tag groups the access that Claude can use in Slack into Bundles. A Bundle is a named set of access for a Slack channel or a Slack workspace, and it covers five kinds of things: connectors, Plugins, repositories, credentials, and domains. The Claude API represents a Bundle as a `BetaClaudeTagBundle` object.

An organization can work with Bundles in two places. Both claude.ai and the Claude Tag API let it create a Bundle and edit one. Two operations belong to claude.ai alone: changing a Bundle's connectors and deleting the Bundle.

Through the API, a Bundle comes into existence with `POST /v1/organizations/claude_tag/bundles`, the Create Bundle endpoint, which is in beta. The call does not give Claude any access. A Bundle that was just created grants nothing and is not attached to anything.

The endpoint answers with the `BetaClaudeTagBundle` object, which has seven fields:

| Field | Meaning |
|---|---|
| `type` | The value `"bundle"` |
| `id` | The Bundle's identifier, which starts with `capp_` |
| `display_name` | The Bundle's name, always set |
| `description` | What the Bundle is for, or null when it has none |
| `instructions` | Instructions for Claude, or null when it has none |
| `created_at` | Date-time at which the Bundle was created |
| `updated_at` | Date-time of the last change to the Bundle |

Code that reads this object can rely on `display_name` being a string, but it has to handle null in both `description` and `instructions`.